**Every request in an accepted batch comes back `errored`**

A Claude API batch can be created successfully and then return `errored` for all of its requests, each holding an `invalid_request_error`. One explanation is an end customer's user profile ID that has valid formatting but fails the remaining validation. In a workspace with no user profile attached, batch creation looks at nothing beyond the ID's format, so the failure surfaces in the per-request results. Successful creation in Message Batches therefore doesn't confirm that the `anthropic-user-profile-id` value passes the full check.